Tomás, the Microsoft 365 admin at a logistics company, has been asked for the unique IDs of every document label so that rules for the Claude for Office add-in can be written. He would rather not register a new application just to read a list.

He doesn't have to. The Purview compliance PowerShell module lists Microsoft Purview sensitivity labels with their GUIDs, and no app registration is needed because it uses Microsoft's first-party sign-in. The module is installed once, then he connects with his admin account and prints the labels in priority order:

```powershell
# One-time: Install-Module ExchangeOnlineManagement
Connect-IPPSSession -UserPrincipalName admin@theirtenant.com
Get-Label | Sort-Object Priority | Format-Table Priority, DisplayName, Name, Guid, ParentId
```

The access-policies command of the claude-for-msft-365-install plugin asks the admin to paste this table, and the GUIDs then go into `access_policies` statements.